**How long after someone uses Claude does the spend appear in the Claude Enterprise Analytics API, and when can I stop re-fetching it?**

Cost and usage data is typically available within 4 hours of the underlying usage, but it might take up to 24 hours. This is a different freshness model from the daily snapshots of the engagement and adoption endpoints.

The second half of your question has no fixed answer. Values can change later, and there is no set date after which a month's values are final. Treat a stored figure as the value at the time you fetched it. When you request recent days again, replace your stored rows instead of merging them, so that the same cost is not counted twice.